**Is there a Claude API call that shows activity for my whole organization over a span of dates? I was guessing it lives somewhere under the analytics paths.**

Your guess is right. The endpoint is called Get Activity Summaries, and it belongs to the organization analytics part of the Claude API. You call it with the GET method at this path:

```
GET /v1/organizations/analytics/summaries
```

It returns activity summaries that are organization-wide, meaning that they describe the organization as a whole, and they cover a date range. If you are looking for it in the Claude API reference on platform.claude.com, it is documented on the page titled Summaries, under the heading Get Activity Summaries.